Developers embedding a Zoom meeting in a web page should not treat the two web integration options as one API with two looks. The full-page option and the embeddable option are "two completely different APIs with different patterns." These options are Client View and Component View of the Zoom Meeting SDK for Web. The warning comes from `zoom-meeting-sdk-web`, a skill in the partner-built Zoom plugin for Claude, published in the GitHub repository anthropics/knowledge-work-plugins.